**Scope of `event_deltas[]` previews: one connection, one thread**

The `event_deltas[]` parameter enables previews of text while the model is generating it. In Claude Managed Agents (beta) it is accepted both by the session-level stream and by each session thread's stream at `/v1/sessions/{session_id}/threads/{thread_id}/stream`. Its reach is limited to whichever thread the connection is reading. Previews from a child thread never reach the session-level stream, so a subagent can be watched live only through a connection to that subagent's own thread stream.